A tool confirmation is the `allow` or `deny` reply that an application sends for a paused tool call in a Claude Managed Agents session. Reconnecting does not remove that duty. Paused calls arriving on the live stream need a reply, and so does any `ask` in the listed history that has neither a confirmation nor a result. This form needs Claude PHP SDK 1.0.0 or later. `approve()` is a function you write, and it should deny when the run is unattended.

```php
use Anthropic\Beta\Sessions\Events\ManagedAgentsUserToolConfirmationEventParams;

$client->beta->sessions->events->send(
    $session->id,
    events: [
        ManagedAgentsUserToolConfirmationEventParams::with(
            result: approve($event) ? 'allow' : 'deny',
            toolUseID: $event->id,
        ),
    ],
);
```